An entire investment team can work from a senior colleague's method, and the firm can keep improving that method over time, once it has been put in writing. The method might cover building a model or clearing a break. It is written as instructions that Claude follows much as an employee would, and such instructions are called a skill. Anthropic's guide "The AI investment firm" names this practice "write down methods as skills."